Seeing what an organization's Claude usage cost with discounts applied, next to its list price, takes two fields from the beta endpoint `/v1/organizations/analytics/cost`. The discounted figure, from which credits have not yet been subtracted, is `amount`. The list-price figure is `list_amount`. Parse each as a decimal string and divide by 100 to get US dollars, because the unit is cents.